Recovery from a full disk isn't finished when PostgreSQL restarts on a Docker Compose deployment of self-hosted Claude Managed Agents. If the space was consumed by a command that an agent ran, that same command can execute again and refill the disk. Without delay, find the session responsible and interrupt it. After the interrupt, continue by freeing more disk space.